# Runbook: OpenTelemetry dependencies for Ruby and PHP apps that use the Anthropic SDK

Follow this runbook before you write any tracing code. OpenTelemetry setup for the Anthropic SDK begins with installing the latest SDK version or upgrading to it. Setup instructions exist for Python, TypeScript, C#, Go, Java, PHP, Ruby and Rust, and this runbook covers Ruby and PHP.

## Ruby

1. Open the `Gemfile` and look for `anthropic`.
2. When the gem is absent, add it:

   ```bash
   bundle add anthropic
   ```

3. When the gem is already listed, update it instead:

   ```bash
   bundle update anthropic
   ```

4. Only if the app doesn't use the OpenTelemetry SDK yet, run:

   ```bash
   bundle add opentelemetry-sdk
   ```

## PHP

1. Require the Anthropic SDK together with Guzzle at version constraint `^7`:

   ```bash
   composer require "anthropic-ai/sdk" "guzzlehttp/guzzle:^7"
   ```

2. Only if the app doesn't use the OpenTelemetry SDK yet, run:

   ```bash
   composer require open-telemetry/sdk
   ```

## Why the last step is there

The Anthropic SDK emits spans, the records of traced operations, inside your application. Sending them to an observability platform is the job of your application's OpenTelemetry exporter. An app that is new to OpenTelemetry therefore installs the OpenTelemetry SDK with a console exporter, which prints spans so that you can read them before a platform is connected. An app that already uses the OpenTelemetry SDK needs only the Anthropic SDK install or upgrade at this stage.

Note the spelling difference between the two ecosystems: the Ruby gem is `opentelemetry-sdk`, while the Composer package is `open-telemetry/sdk`.